A bakery chain's production-planning instructions have cleared review and testing, yet they still sit on one developer's laptop. Colleagues building other Claude tools ask for copies, and nobody can say who maintains them.

The instructions are an Agent Skill, and the deploy step of the enterprise lifecycle covers both gaps. First, the developer uploads the Skill through the Skills API (`/v1/skills`), which makes it available to all members of the workspace. Sharing works differently on Claude Models on Google Cloud (Anthropic managed). Second, the developer documents the Skill in the organization's internal registry with its purpose, owner and version:

- Purpose: daily production planning
- Owner: bakery systems team
- Version: the currently deployed one

Skills uploaded through the Skills API are not covered by automated security scanning, so this deployment relies on the review checklist and version pinning.